**Getting another ID token down the road**

*My app uses Sign in with Claude and will want a fresh ID token some time after login. Can I sort that out once the user is signed in?*

Plan for it at the start. An app that needs a new ID token later should ask for a refresh token in Step 1 of the flow, the step where your back end sends the user's browser to the authorization endpoint, `https://auth.claude.com/oauth/authorize`, to sign in and approve the app.

Asking for a refresh token is a change to that step, so decide before you write the handler for your Claude sign-in button. The service is in beta, and its endpoints, parameters, and behavior can change.